**Where does the system prompt go when I count tokens with Anthropic's Python SDK? I tried to guess and wasn't sure it was being included.**

Pass it in the `system` argument, the same way you would when creating a message. The `count_tokens` method accepts the same structured inputs as message creation, so `model`, `system` and `messages` carry over directly:

```python
response = anthropic.Anthropic().messages.count_tokens(
    model="claude-opus-5-6",
    system="You are a scientist",
    messages=[{"role": "user", "content": "Hello, Claude"}],
)

print(response.json())
```

In Anthropic's example on `claude-opus-5-6`, the output is:

```json
{ "input_tokens": 14 }
```

That single number is the total of input tokens for the request as passed, system prompt included. It is an estimate, so the real message may use a slightly different amount.